**Q: There's a website I have to fill forms on every week, and it has no API. Is that something Claude Code can automate, or does it only touch files in my repo?**

Claude Code can reach beyond your codebase through integrations, and the Chrome integration is the one for this job. It lets Claude control your browser, working with the sessions that you're already logged in to.

Filling in forms is one of its intended uses, and so is automating a site that offers no API, so your weekly chore fits on both counts. The third main use is for developers: testing web apps in the browser.